**Q: I'm new to Medicare coverage documents and can't tell whether the rule I need is national, regional or a billing document. Where should I begin with the CMS Coverage connector?**

Start with `cms_search_all`. The Healthcare MCP Tool Reference in Anthropic's Prior Authorization Review Skill (anthropics/healthcare repository) describes it as a unified search across NCDs, LCDs and Articles, and calls it a good starting point when the document type is unknown. NCDs are National Coverage Determinations, the national-level Medicare policies. LCDs are Local Coverage Determinations, the regional policies from Medicare Administrative Contractors. Articles are billing and coding guidance documents related to LCDs. The CMS Coverage MCP connector also has a dedicated search for each type: `cms_search_ncds`, `cms_search_lcds` and `cms_search_articles`.